**Instructions that a pull request session doesn't follow**

Ahmed adds his team's pull request conventions to `CLAUDE.md` on a feature branch, and asks the operator to copy them into the runner image too. Ordinary sessions respect them, but PR Steward behaves as if neither copy existed.

That is expected in Claude Code self-hosted environments (public beta on Team and Enterprise plans), where a runner process executes cloud sessions on your own infrastructure. In a PR Steward session, Claude Code loads no `CLAUDE.md` or rules file from the runner. This covers both places Ahmed tried: the runner image and the repository's checkout on the runner.

PR Steward reads the repository's instruction files from its default branch. Ahmed needs to merge the conventions into that branch. Rebuilding the image or restarting the runner won't deliver them to PR Steward.